A solo developer of a chess-coaching app has set aside a week to rework it for Claude Haiku 5.5, having heard that replayed reasoning can be rejected. The app sends a fixed system prompt and a fixed tool list, and each request adds new messages after the old ones.

That week isn't needed. Claude Haiku 5.5 has preserved thinking: the Claude API compares each returned `thinking` block's `signature` with the `system` prompt, `tools` and earlier messages. Migration applies only to a harness (the code that builds requests) that changes earlier turns, the system prompt or the tool list between requests, even indirectly. If none of them changes, there is nothing to migrate.

The developer should still rule out indirect changes, such as a URL's bytes, an unpinned MCP tool list or a proxy. Retries, rewinds and `cache_control` markers don't count as edits.